Recurring jobs pile up at a property-management firm on Claude Enterprise: Cowork drafts weekly tenant newsletters in the cloud, and Claude Code tidies the website repository on a cloud schedule. A developer has been guessing from timestamps which conversation came from which job.

For Cowork, the Compliance API removes the guesswork. Each run of a cloud scheduled task appears as a remote session, meaning a session in the cloud, with the same owner as the task. The session's `scheduled_task_id` field identifies the task whose run started it, so the developer can group on that field.

Claude Code differs. Every run of its cloud scheduled tasks is a Claude Code cloud session, which the session endpoints usually don't return. They can return a run that belongs to a project in the new projects experience (beta coverage); the `project_ids[]` filter is relevant there.